The v0 design of Anthropic's test impact analysis service, which picks the tests to run on each change, ran as a single process. Sachin Malhotra explained the reason in his September 2026 article: keeping a running history per test meant that a single writer had to apply the results. That constraint prevented the team from sharding the service horizontally, meaning spreading its work across multiple workers.